Checking a version of a Claude Managed Agent against known answers yields a file named `evals/results-<agent-version>.json`, which holds usage and the verdicts from `outcome_evaluations[]`. It is produced by `run-evals.sh`, a loop that opens one session for every test case and sends the kickoff. A test case is a folder pairing `input.*` with `expected.md` or a known-good artifact. Together the cases form the golden set that Anthropic's launch-your-agent skill stores in `evals/`.